**`BatchExecuteStatement`**

`BatchExecuteStatement` is an Amazon Redshift Data API action that runs up to 40 statements as a single transaction. It takes the usual connection fields plus a `Sqls` array, as in this example from the redshift-api skill of Anthropic's claude-tag-plugins repository:

```json
{"Sqls": ["CREATE TEMP TABLE tmp AS SELECT 1", "SELECT * FROM tmp"], "StatementName": "batch"}
```

The response is `{"Id": "..."}`. Calling `DescribeStatement` with that parent `Id` returns a `SubStatements[]` array, whose IDs are the parent ID with a `:1`, `:2`, ... suffix. To fetch results, `GetStatementResult` needs the sub-statement's `Id`.